Every Friday afternoon, a bakery owner opens Claude, pastes the same long request for a summary of the week, and waits for the result. She keeps the wording in a notes file so she doesn't have to retype it.

Scheduled tasks in Claude Cowork replace that routine. She describes the job once, and Claude runs it automatically on a recurring basis, delivering the finished output each time. Reports, briefings, and summaries are all typical results. A scheduled task can also be run on demand, which helps when she wants the summary on a Wednesday instead.

The feature is included on all paid plans: Pro, Max, Ultra, Team, and Enterprise. In Cowork, she starts by clicking "Scheduled" in the left sidebar and then "New task" in the upper right.